Tomás is an account director at an agency with a dozen clients, several of them selling in more than one marketplace. Month-end reporting means logging in and out of accounts for days.

The Claude marketplace listing for Adspirer Marketing Analytics & Attribution says the plugin is "Built for agencies and in-house teams." Three capabilities back that up. It offers multi-account and multi-marketplace reporting. It supports client reporting "across your whole book," meaning the agency's full set of clients. It also allows switching between brands and accounts in conversation.

Tomás could review one client's results, then name another brand and continue in the same conversation. The listing addresses in-house teams as well, such as a marketing department handling several brands. The plugin reads and analyzes these accounts but cannot create, modify, pause or spend anything in them.